# Briefing for Reviewing Attorneys: Reading a Clearance Flag List

**Subject.** This briefing covers output from the `clearance` skill in `ip-legal`, the IP Counsel plugin in Anthropic's anthropics/claude-for-legal repository.

**Why a memo arrives.** The skill is intended for the stage before a full professional search. Its triggers are a newly proposed trademark, a question about whether a mark is available, a request for a knockout search, or a need to assess likelihood-of-confusion factors early.

**Knockout flags.** The knockout check concerns intrinsic bars, which are problems in the mark itself that apply regardless of prior registrations. The skill lists eight:

1. Generic
2. Descriptive
3. Deceptive
4. Geographic
5. Surname
6. False connection
7. Prohibited matter
8. Functional

**Confusion flags.** The skill directs Claude to use the likelihood-of-confusion factors of the applicable circuit, naming du Pont, Polaroid and Sleekcraft and leaving room for others. The instruction is "Flag each; never conclude." The skill never reaches a finding of "not confusingly similar." Where a point is uncertain, Claude is told to flag it, and the decision belongs to the attorney.

**Empty results.** A memo reporting "no obvious conflicts" records that the triage found nothing. According to the skill, that result does not mean the mark is clear, and clients have been sued over marks that passed a knockout search.